**The rationale stated in estate-and-tax-brief**

estate-and-tax-brief, a skill in Anthropic's Claude for Financial Advisors plugin, gives its own reason for existing. According to the skill's instructions, the mismatch between "what the documents say" and "what the accounts show" is where estate plans quietly fail. The skill adds that such failures often go unnoticed until it is too late to fix them. Its brief therefore tells the advisor whether a household's accounts are set up the way the estate plan intends.